**Q: Can a Zoom Events app check whether an event's emails went out, and which scope would it need?**

It can, with the classic OAuth scope `zoom_events_email:read` or its admin variant, `zoom_events_email:read:admin`. The partner-built Zoom plugin for Claude in anthropics/knowledge-work-plugins, whose scopes reference is drawn from Zoom's developer docs, describes both as "View emails for an event" and gives them the same two associated APIs. List event emails sent status is the one that reports on sending, and List event email types returns the types of email for the event. Both are listing calls, in keeping with a read scope.